**How do I verify the signature on a Sign in with Claude ID token?**

*Where are the keys? And can I just pass my library the full algorithm list from the discovery document?*

The ID token is a JSON Web Token (JWT): a set of claims about your user, signed by Anthropic. Verify it with a JWT library, and point that library at Anthropic's public keys, which live at the `jwks_uri` listed in the discovery document.

Don't accept the whole algorithm list. Permit only the one signing algorithm that your own app uses. That is ES256, unless you switched your app to RS256, in which case RS256 is the single one to allow.

A valid signature isn't the end of validation: `iss`, `aud`, `exp` and `nonce` need checking too. Sign in with Claude is currently a Beta Service.